During one of its own deployments, or at any other time, Anthropic can close a connection from your Claude Enterprise MCP tunnel. New requests move to another open connection and the tunnel client reconnects unaided. Escalate only when a pod stops being Ready, every connection has been down for more than 1 minute, or the `attempt` value climbs steadily; then handle it as a tunnel client that never connects. Otherwise the log line `relay disconnected, reconnecting`, where `relay` means Anthropic's tunnel endpoints, is expected.